A QA analyst receives a folder called `gallery` from a coworker, who says it adds a small panel to Claude Code. She wants to see it working on her own machine today.

The folder is a Claude Code mod, and the `--plugin-dir` flag runs a local one. In her shell, she moves to the directory that holds `gallery` and starts Claude Code from there:

```bash
claude --plugin-dir ./gallery
```

For a mod in a differently named directory, that name replaces `gallery` in the path. The next step happens at the Claude Code prompt, not in the shell: she runs the command that the mod adds, `/gallery` in this case. A pane opens with the mod's content, as a sidebar beside the transcript in a wide fullscreen terminal or as a framed region above the prompt otherwise.